"Which turn goes wrong, and in which part of the request?" asks the lead of a delivery-dispatch agent on Claude Opus 5.5. She has forty captured requests from one shift and wants a yes-or-no answer for each step.

Claude Opus 5.5 uses preserved thinking, meaning that a replayed `thinking` block stays valid only while the system prompt, tools and messages before it come back unchanged. The migration script `prefix_diff.py` answers her question pair by pair. Every two consecutive requests get either `MATCH` or `MISMATCH`, and a mismatch adds a verdict written in the API's vocabulary:

```text
kind=system_changed; pattern=system_rerendered; sections=system; changed_validated=system.0
```

This example points at `system`, so she would open the code that builds the prompt. Two cautions apply. The `pattern` value is the script's guess, and a pair whose later request replays zero thinking blocks proves nothing about preserved thinking, whatever its verdict.